"Enrichment by Region" is the step in the scvi-tools skill's spatial transcriptomics reference (Bio-Research plugin, anthropics/knowledge-work-plugins) that compares DestVI cell type proportions across tissue regions. DestVI estimates per-spot proportions from the single-cell reference `adata_sc`. Spots are clustered with scanpy (`sc`) neighbors and Leiden at resolution 0.5, the `prop_` columns are averaged per cluster, and the transposed table is drawn as an annotated seaborn heatmap.

```python
sc.pp.neighbors(adata_spatial)
sc.tl.leiden(adata_spatial, resolution=0.5)

cell_types = adata_sc.obs['cell_type'].unique()
prop_cols = [f'prop_{ct}' for ct in cell_types]
region_props = adata_spatial.obs.groupby('leiden')[prop_cols].mean()

import seaborn as sns
plt.figure(figsize=(10, 6))
sns.heatmap(region_props.T, annot=True, cmap='viridis')
```